**Does farming out lookups to smaller models really speed up a Claude agent? Any numbers?**

It did in the Claude Cookbook's latency optimization demo (November 2026), built on the Claude Messages API. Opus 5.5 acted as the main agent deciding an insurance claim, and it needed three independent facts from the claim record first. When Opus 5.5 answered each question in turn in its own conversation, the median total time was 9.5 seconds. Handing the three lookups to Haiku 5.5 subagents, separate requests running in parallel, brought that to 5.7 seconds, or ×0.60 as long. Every request ran at low effort, and both setups got all five decisions right. Latency changes with service conditions, so your own runs may not reproduce these figures.